**Can I get around the call timeout by backgrounding a long job?**

*Claude Managed Agents, cloud environment, async tools. The idea is to start it in the background and collect the results much later.*

Partly, and it's fragile. In this beta (header `managed-agents-2026-04-01`), a process that a call leaves in the background can outlive that call's timeout, and it can outlive an interrupt too.

Two catches matter for your plan. The process doesn't keep the thread `running`, so thread status tells you nothing about whether the job is done. It can also stop once the sandbox has received no calls for a few minutes, and having a script open doesn't protect it. A job left unattended for a long stretch might not finish.